**Q: So I want Claude to run an outbound calling campaign for me on ThunderPhone. What tools does it have to work with for that?**

The ThunderPhone connector's campaign tools include `create_campaign`, `add_campaign_contacts`, `campaign_action` and `get_campaign_stats`. As the names indicate, they cover creating a campaign, adding contacts to it, acting on it and reading its statistics. ThunderPhone's listing attaches a few conditions to campaigns run from Claude. Starting one needs a second confirmation step before anything changes, pausing or stopping one never waits, and outbound calling requires consent from the people you call. ThunderPhone is the voice AI platform whose phone agents place those real calls.